# Where the Claude for M365 add-in gets its configuration

Organizations that run Claude for Excel, PowerPoint, Word or Outlook through Amazon Bedrock, Vertex AI, Microsoft Foundry or an LLM gateway can supply settings in three places. At load, the add-in ranks them: a bootstrap endpoint (a service that returns per-user configuration) comes first, Microsoft Entra ID extension attributes second, and manifest parameters last. Since per-user values win over manifest defaults, a single deployed manifest is enough for teams with different settings.

Extension attributes suit non-secret gateway, Bedrock or Vertex AI values that differ between users, such as regions or AWS roles. After initial setup, `/claude-for-msft-365-install:update-user-attrs` writes them through Microsoft Graph. The add-in reads them at sign-in, as claims in the user's ID token, when the manifest sets `entra_sso=1`.

The default sign-in uses Anthropic's Microsoft Entra application, which forwards eight keys and no others:

| Path | Keys |
| - | - |
| LLM gateway | `gateway_url`, `gateway_token` |
| Bedrock direct | `aws_role_arn`, `aws_region` |
| Vertex AI direct | `gcp_project_id`, `gcp_region`, `google_client_id`, `google_client_secret` |

`gateway_token` and `google_client_secret` are credentials, and credentials do not belong in extension attributes.

Any key missing from the table, for instance `disabled_features` or the Foundry direct keys, travels in the manifest under Anthropic's application. A bootstrap endpoint can return such a key when it must differ per user.

Five keys cannot come from the two higher-ranked sources at all. Whichever Entra application is in use, `entra_sso`, `graph_client_id`, `graph_cloud`, `entra_scope` and `gateway_auth_source` cannot be set by a claim or by a bootstrap response, so the manifest has to carry them. `bootstrap_url` joins that manifest-only list when sign-in goes through Anthropic's application.